**A connector flow that fails at the token endpoint**

When OAuth sign-in for a Claude connector breaks at the token endpoint, one possible cause is an authorization server that can't handle the `code_challenge` Claude always sends, with `code_challenge_method=S256`. Spec-compliant MCP clients can check for support before the flow begins, because the MCP authorization spec obliges authorization servers to publish `"code_challenge_methods_supported": ["S256"]`. The capability that the authorization server must both implement and advertise is S256 PKCE.